Suppose a developer submits a batch of Claude Messages requests, notices a mistake in the prompts, and wants the batch gone while it is still running. Removal takes two steps in that state. Canceling the batch comes first, and only then is the delete request sent. The second step uses this Message Batches API endpoint:

```
DELETE /v1/messages/batches/{batch_id}
```